Some subagents receive all they need in the Agent tool prompt and have no use for CLAUDE.md instruction files. TypeScript Agent SDK v0.3.271 and later can start such an agent without the user, project and local CLAUDE.md files in its initial context, though managed policy files are loaded regardless. The switch is the boolean `omitClaudeMd` on the agent's `AgentDefinition`. It has no effect if that agent is run as the main thread agent.

```typescript
const agent: AgentDefinition = {
  description: "Use for summarizing a passage",
  prompt: "You summarize the passage in your task.",
  omitClaudeMd: true
};
```